Product counsel at a publishing company is asked whether editors may use AI to draft book blurbs. The decision hinges on a question that his team's written positions never addressed, and he doesn't want a tool to guess.

The use-case-triage skill of the ai-governance-legal plugin, in the anthropics/claude-for-legal repository, takes its criteria from the team's playbook, stored in the practice profile. When that playbook doesn't define a criterion the use case turns on, the skill tells Claude to ask the user:

> "Your playbook doesn't cover [specific question]. What's your default position? I'll add it to `~/.claude/plugins/config/claude-for-legal/ai-governance-legal/CLAUDE.md` so the next triage is consistent."

Counsel supplies the position himself. The reason for recording it in the profile is consistency: a later request that raises the same question is then judged against the same written answer.